**Q: A big file starts downloading on a click and finishes three calls later. How do I tie those moments together for Claude?**

Use a `download_id` that your application assigns, such as `"dl-1"`, and repeat it on each related event. The Claude API's browser use tool (`browser_toolset_20260801`) has you report downloads in the `state_changes` array of the `browser_state` block, on the result of the call during which the event occurred.

Downloads run asynchronously and can span several results, so there are three event types: `download_started`, `download_completed` and `download_failed`. In your case the click's result carries this:

```json
"state_changes": [
  { "type": "download_started", "download_id": "dl-1", "url": "https://example.com/pricing/price-list.csv" }
]
```

The result of the call that is running when the file finishes then carries `download_completed` with the same `"dl-1"`.